**How does the Managed Agents server log in to a cloud secret manager?**

*The AWS, Google and Azure `secret_store` examples have no login fields. What am I missing?*

Nothing is missing from those examples. A self-hosted Claude Managed Agents server reuses authentication approaches that it already has for each cloud. With AWS Secrets Manager and Google Cloud Secret Manager, it authenticates the same way that it does for inference. With Azure Key Vault, it uses Microsoft Entra ID, just as it does for Microsoft Foundry. Your remaining job is granting that identity access, using the files in the release archive's `iam/` directory. HashiCorp Vault is the case where you choose a login method in `secret_store`, the settings section that tells the server where to keep vault credential secrets: one of `approle`, `kubernetes` or `token_file`.